The original setup files of a customer-owned Amazon S3 bucket in Enterprise Frontier Safeguards (EFS, in beta) are what you restore its IAM roles from. With Terraform, rerun the apply command in the header of the bucket's Terraform file, using the same folder, region and values as before. With your own tooling, re-create the roles under the same names, taking trust policies and permissions from the file that the **Connect storage** dialog provided. A missing file means contacting your Anthropic account team, and a missing Terraform folder means contacting them at once.